**Looking for Claude Code in Microsoft Visual Studio 2022**

Developers who work in Microsoft Visual Studio 2022, as opposed to VS Code, will not find a Claude Code integration for it, because there is none at present. To use Claude Code through an IDE integration, they need one of the supported editors: IntelliJ, PyCharm or another JetBrains IDE, or else VS Code, Cursor or another VS Code fork.